An engineering manager has just had Claude build a tool for reviewing code. He wants to know what the delivered file will be called and how he takes it into use.

Following the create-cowork-plugin skill in Anthropic's knowledge-work-plugins repository, Claude names the packaged file after the `name` field in the plugin's manifest, `plugin.json`. If the name is `code-reviewer`, the output is `code-reviewer.plugin`. That file then appears in the chat as a rich preview, where he can browse the files it contains and accept the plugin by pressing a button. This delivery closes Phase 5, Review & Package, the last of the skill's five phases, and it requires the Cowork desktop app with access to the outputs directory.